To cap the spend of every session fired by a scheduled deployment in Claude Managed Agents, a developer sets the budget on the deployment itself, and each fired session receives a copy. Clearing that setting and adding it again later is allowed, unlike on a single session, where removal is one-way. The setting with these looser update semantics is the deployment budget.